Working from blog posts and an old pull request thread, Priya has been implementing a server that offers structured workflow instructions to AI agents. The posts disagree with one another, and she wants the authoritative text.

What she needs is the official specification of the Skills extension for the Model Context Protocol (MCP), the extension through which agent skills are discovered, distributed and consumed. It is published in the GitHub repository modelcontextprotocol/ext-skills at the path `specification/beta/skills.mdx`, and the full address is https://github.com/modelcontextprotocol/ext-skills/blob/main/specification/beta/skills.mdx. The path includes a `beta` directory. An overview of the extension is also available on the MCP website. Priya can read the website overview for orientation and then check her server against the specification in ext-skills, which the Skills Over MCP Working Group maintains.